A software tester who surfs before work has a habit of taking inventory. When she adds a tool, she writes down what parts come with it and what address it talks to. She had found a wave and tide add-on for Claude and wanted to fill in her notes first.

The add-on was the Supersurf plugin, and its Claude marketplace listing has a "What's included" list with two entries.

The first entry is named Supersurf. It is the connector, the part that links to an outside service, and it connects to `mcp.supersurf.app`.

The second entry is `supersurf-forecast`. Its description says it answers where and when to surf, a spot's forecast and tides, and the surf schools near that spot, from Supersurf's forecasts.

Her notes therefore needed two lines: one connector with the address `mcp.supersurf.app`, and one component called `supersurf-forecast`.